# Per-task messages in the TypeScript Agent SDK

An application built on the TypeScript Agent SDK (`@anthropic-ai/claude-agent-sdk`) can follow an individual task through two system messages. One reports ongoing activity, and the other reports a change of state.

## Activity: `task_progress`

`SDKTaskProgressMessage` has `type: "system"` and `subtype: "task_progress"`. It is emitted periodically for as long as a subagent or background task is running. Each one includes `task_id`, `description` and a `usage` object with three numbers: `total_tokens`, `tool_uses` and `duration_ms`. Five more fields are optional: `run_id`, `tool_use_id`, `subagent_type`, `last_tool_name` and `summary`.

The meaning of `summary` depends on the kind of task. On a subagent task it is a progress summary generated by a model, and it is filled in only when the `agentProgressSummaries` option is enabled. On a backgrounded MCP tool call it is the most recent progress that the MCP server reported, and `agentProgressSummaries` has no bearing on it.

## State: `task_updated`

`SDKTaskUpdatedMessage` has `type: "system"` and `subtype: "task_updated"`. It arrives when a background task's state changes, for example from `running` to `completed`. The change is carried in a `patch` object, which the host application merges into a local task map keyed by `task_id`.

```typescript
patch: {
  status?: "pending" | "running" | "completed" | "failed" | "killed";
  description?: string;
  end_time?: number;
  total_paused_ms?: number;
  error?: string;
  is_backgrounded?: boolean;
};
```

All six fields are optional, so a single patch is not a complete task record. `end_time` is a Unix epoch timestamp in milliseconds, which makes it directly comparable with `Date.now()`.